After a 503 partway through signing out a Claude Enterprise member, simply send the same call again. The status signals a temporarily unavailable service, nothing already ended is restored, and the repeat finishes the remainder. Repeating after success is safe as well, since it catches OAuth tokens, sessions, or trusted devices acquired in the meantime and answers 200 when there are none. These retry rules apply to the Admin API's beta member sign-out request, `POST /v1/organizations/users/{user_id}/sign_out`.